**Briefing: endpoints that invite, add and promote people in Zoom Team Chat**

*Subject.* The Zoom Team Chat API has separate endpoints for sending a contact invitation, for managing who belongs to a shared space and for managing who administers one. The paths and operation IDs here are those in the Team Chat reference of the `rest-api` skill, part of the partner-built Zoom plugin in the repository anthropics/knowledge-work-plugins.

*Contact invitations.* Sending a new contact invitation is done with `POST /chat/users/{userId}/invitations`. The operation is named `sendNewContactInvitation`, and it is the only one under the Invitations tag. Its path takes a user ID rather than a space ID.

*Space membership.* One path, `/chat/spaces/{spaceId}/members`, handles the members of a shared space through three methods. `GET` lists the members (`listSharedSpaceMembers`). `POST` adds members (`addSpaceMembers`). `DELETE` removes members from the space (`deleteSpaceMembers`).

*Space administrators.* A second path, `/chat/spaces/{spaceId}/admins`, changes a person's role. `POST` promotes shared space members to administrators (`promoteSpaceMembers`), and `DELETE` demotes administrators to members (`demoteSpaceAdmins`). The reference lists no GET for this path.

*Point to watch.* The two DELETE operations do different things. On `admins`, DELETE turns an administrator into a member. On `members`, DELETE removes members from the shared space. The three POST operations are also distinct:

```
POST /chat/users/{userId}/invitations    sendNewContactInvitation
POST /chat/spaces/{spaceId}/members      addSpaceMembers
POST /chat/spaces/{spaceId}/admins       promoteSpaceMembers
```

*Before building.* The reference defines itself as a tool for endpoint discovery and inventory, and it directs implementers to the Zoom API Hub operation page for exact scopes.